Linked organizations in Anthropic's Verification Portal share one acceptance of the Platform Zero Data Retention terms. Accept the terms a single time, in a linked organization that is on the Claude API. The acceptance extends to each linked organization that meets two conditions: it isn't HIPAA-ready, and it is set to **Customer use**. Where a linked organization is on a cloud platform, ask the Anthropic account team to check its **Customer use** setting.